**Finding a user's email and the activity summaries in Claude Enterprise Analytics responses**

To get the email of the user in a per-user usage or cost report from the Claude Enterprise Analytics API on API version `2026-10-21`, read `actor.email_address`; the earlier `actor.email` is absent. To get the contents of an activity summaries response on that version, read `data`, since the field named `summaries` is no longer returned. A reporting job migrating from `2023-06-01` is affected if it reads either old name.